**Q: Just checking my understanding: the Zoom Video SDK on Linux is callback-driven, so I subclass an interface and register it to hear about events. Correct?**

That is correct. The Zoom Video SDK communicates through callbacks, and your application implements delegate interfaces to receive events. As the Video SDK Linux guide in the Zoom plugin for Claude shows, the main event delegate is a class that derives from `IZoomVideoSDKDelegate`. You register an instance with `addListener` on the main SDK object:

```cpp
class MyDelegate : public IZoomVideoSDKDelegate {
public:
    virtual void onSessionJoin() override { /* Session joined */ }
    // ... many more callbacks
};

// Register delegate
video_sdk_obj->addListener(new MyDelegate());
```

That one delegate covers session, user, video, audio and share events. Raw video frames and virtual devices have separate interfaces of their own.